**How do I see which version of a dependency Claude Code picked for my plugin's range?**

Run this in your shell:

```bash
claude plugin list
```

A dependency that Claude Code resolved from a git tag appears with its version followed by a 12-character commit suffix, for example `2.1.0-8713c5b11005`. If your plugin's `plugin.json` declares `{ "name": "secrets-vault", "version": "~2.1.0" }` and the list shows `2.1.0-8713c5b11005` for `secrets-vault`, the constraint resolved to version `2.1.0`, with `8713c5b11005` as the commit suffix.